**Deciding whether a Claude response is ready for `json.loads`**

JSON output from the Claude API might not match its schema when a response stops for an unexpected reason. A Python program can guard against that by looking at why generation ended before touching the content. After `client.messages.create()` returns, it collects the text blocks and decodes the last one under a single condition, and otherwise reports that nothing usable arrived. The condition is a stop reason of `end_turn`.

```python
response = client.messages.create(
    model="claude-opus-5-6",
    max_tokens=1024,
    messages=[{"role": "user", "content": "Extract the city: The meetup is in Lisbon."}],
    output_config={
        "format": {
            "type": "json_schema",
            "schema": {
                "type": "object",
                "properties": {"city": {"type": "string"}},
                "required": ["city"],
                "additionalProperties": False,
            },
        }
    },
)

if response.stop_reason == "end_turn":
    texts = [block.text for block in response.content if block.type == "text"]
    print(json.loads(texts[-1])["city"])
else:
    print(f"No usable output: {response.stop_reason}")
```